The Slop Test, a checklist for outreach drafts in the outreach-composer skill of Anthropic's Small Business plugin, supplies a sample note for Claude to give the business owner when a draft has no hook (no signal, connection or specific detail to cite). The note reads:

```
No specific trigger on this one, so it's a straight cold intro. Shorter on
purpose — there's nothing to reference and pretending otherwise is worse.
```

It labels the message as cold and explains that the short length is deliberate.